**`regenerate_signing_secret` for organization webhooks**

The Admin API request below replaces the signing secret of an organization webhook endpoint, the `whsec_` value used to verify events that Anthropic sends about your Claude API organization (beta):

```
POST /v1/organizations/webhooks/{webhook_endpoint_id}/regenerate_signing_secret
```

The old secret stops working at once. From that moment Anthropic signs every delivery with the new secret, and this includes retries of events that were first attempted earlier. Update your receiver right away.